An account manager at a medical-supplies distributor keeps her customer records in Salesforce. She would like those records connected when she drafts replies with Claude, and she asks a colleague whether the support plugin expects a different system.

In the Customer Support plugin from anthropics/knowledge-work-plugins, the relevant category is CRM, which the plugin's files mark with the placeholder `~~CRM`. The server included for it is HubSpot. Two other options are listed: Salesforce and Pipedrive.

Her colleague's answer is that HubSpot is the included choice rather than the only one. The plugin describes workflows by category instead of by product, and although `.mcp.json` pre-configures specific MCP servers, any MCP server in a category works. Once she connects an MCP server for Salesforce, `~~CRM` refers to Salesforce; a team on Pipedrive would do the same with its own server.